A Vice President at a bank typically holds a mid-level position, while someone with the same title in tech is in senior leadership. Industry context of this kind is what basic manual lookups and fuzzy (approximate) matching of job titles failed to capture at one workforce analytics company before it adopted AI. Anthropic's case study uses the example to describe the starting problem of Aura Intelligence, which later moved to Claude in Amazon Bedrock.